**Can I fetch a session's past events instead of streaming?**

*I'm fairly new to Claude Managed Agents. So far I've only seen the live stream in the Rust SDK. Is there some way to look up what already happened in a session, say while my laptop was offline for a minute?*

There is. The object that opens streams can also list the session's event history:

```rust
let events = client.beta().sessions().events();
```

Call `events.list(&session.id).auto_pager()` on it to read that history, which includes the events a dropped stream never delivered. The method is part of the beta API and adds its beta header itself.

When catching up after going offline, reopen the stream with `events.stream(&session.id)`, then read the history. Some of the listed events will be ones you handled before the drop, so skip those by event ID.